No founder email is to be sent without the user's explicit approval in Anthropic's private equity sourcing workflow. Review starts earlier too: the shortlist of target companies always goes to the user before any emails are drafted, and an unclear firm intro or unclear investment criteria call for a question ahead of drafting. Claude receives these instructions from the deal-sourcing skill in the GitHub repository anthropics/financial-services.